**Troubleshooting: a Claude Enterprise member can't use web search**

*Symptom.* A member whose role is set to "Custom" in a Claude Enterprise organization reports that web search is unavailable in conversations.

*Background.* Four levels decide feature access, and the most restrictive one wins. Check them in order.

**1. Platform-level override.** Anthropic can force-enable or force-disable certain features under your organization's contract. If the feature is force-disabled, nothing in organization settings changes it.

**2. Organization-level setting.** See whether an Owner or Primary Owner has turned the feature off for the entire organization. While it is off there, no custom role can grant it. It must be enabled before roles control who gets access.

**3. Custom role permissions.** A custom role is a set of permissions that grant or restrict capabilities. Look through all of the member's custom roles for the Web search capability. One grant is enough: if any of the roles includes it, the member has it.

**4. User-level setting.** When the role grants the feature and it is still missing, the member may have disabled it in their own settings.

*Related symptoms.* The same four checks apply to the other conversation capabilities. Match the complaint to the capability name at step 3:

| Complaint | Capability |
|---|---|
| No chat on web, desktop, or mobile apps | Chat |
| Can't run code or create files in conversations | Code execution and file creation |
| Can't use memory across conversations | Memory |
| Can't search the web in conversations | Web search |